Three choices are available for stating where an organization stands on a security control in claude.ai. The person making the record can mark the control Completed, mark it Accepted risk, or mark it Failed. Anthropic keeps the chosen option among the stored fields of that record. The record is a Security posture attestation, and the chosen option is called the attestation's value.